**Is it safe to disable the KMS key on an EFS bucket we barely use anymore?**

*I'm tidying up AWS KMS keys and found the one attached to our Enterprise Frontier Safeguards S3 bucket.*

Leave that key enabled. For as long as you keep a customer-owned Amazon S3 bucket used with Enterprise Frontier Safeguards (EFS, in beta), don't disable its KMS key and don't schedule the key for deletion. Either action makes writes to the bucket and reads from it start to fail. The rule also covers a bucket that shows as **Draining**, meaning no workspace uses it now but one did before. If someone has already disabled the key, the fix is to enable it again.